Working across a desktop and a laptop, Raj has the desktop's Claude Code session send the laptop's session a note that includes `@src/billing.ts`. He expects the file's contents to come along, but the receiving session gets only the words.

This is how Claude Code's cross-session messaging works: a message from another session arrives as plain text. When it mentions a file or an MCP resource with `@`, the receiving Claude sees the mention exactly as written, and Claude Code attaches nothing. That holds whether the message starts a new turn or arrives during one.

The mention is still useful as a pointer. The receiving Claude can open the path with its own tools, subject to that session's permissions. It opens the path on the receiving machine, which for Raj means the laptop's copy.